Code that builds its list of opening messages at runtime can end up with zero of them, and Claude Managed Agents does not reject the session create request for that. The result is a session that sits in `idle` with no work started; provisioning of its sandbox waits until the session first needs one. If a new session appears to do nothing, check whether the list was empty, because an empty `initial_events` counts as not sending the field at all.